Read access and write access overlap in only one place for Anthropic's review IAM role in a Claude Platform customer's Enterprise Frontier Safeguards (EFS) S3 bucket. Cases can be written, read back and listed, and they sit under `review-cases/`. Summaries and notices can be written but not fetched, since `s3:GetObject` does not cover `review-summaries/` or `review-notices/`. The customer's own responses run the other way: the role reads and lists them, never writes, changes or deletes them, and finds them under `review-responses/`.